C2SP tlog-tiles is an open specification for serving a transparency log as signed checkpoints plus static, cacheable tiles of hashes and entries. Anthropic's Access Transparency transparency log, in beta on the Compliance API, relies on it and on a second specification, C2SP signed note. Between them, the two define the wire formats in which the log's tiles, entry bundles, and checkpoints are served. The texts are at https://c2sp.org/tlog-tiles and https://c2sp.org/signed-note. A checkpoint here is the short signed statement that commits to every entry in the log so far.